A token is the mechanism behind fallback credit, a beta (`fallback-credit-2026-07-01`) on the Claude Messages API. The refused response hands it out in `stop_details.fallback_credit_token`, although some refusals have none. The application passes that value back in the `fallback_credit_token` parameter of its retry, and billing then treats the conversation as though it had been on the fallback model from the start. The token has a second use: it can allow the fallback model to finish an answer that the first model left partial.